**`--client-config` and its overrides (MCP Inspector CLI and TUI)**

`--client-config <path>` points the MCP Inspector's CLI and TUI clients at the install-level client config, which defaults to `~/.mcp-inspector/storage/client.json`. Its fallback is `MCP_CLIENT_CONFIG_PATH`, a variable that `mcpdo`, the separate experimental connection client, also reads. Three flags override `client.json`: `--client-id <id>` gives the OAuth client ID for a static client, `--client-secret <secret>` gives the secret for a confidential client, and `--client-metadata-url <url>` gives a CIMD metadata URL. None of those three has an environment variable.